A plugin installed at project or local scope may be absent from a Code session over SSH, while a user-scope plugin that the project had turned off appears there. The fix for the missing plugin is to install it on the host or at user scope. The extra plugin is held back only if managed or user settings stop it. Both effects come from a breaking change in Claude Desktop v6.28899.2 (2026-11-19), which made SSH sessions disregard the project's plugin settings on the user's computer.